The plugins in Anthropic's knowledge-work-plugins GitHub repository, the sales plugin among them, are tool-agnostic. They describe workflows in terms of categories of tool, such as CRM, chat and email, rather than in terms of specific products. The sales plugin's `.mcp.json` file pre-configures specific MCP servers, which are the connectors that give its skills access to those tools, but the list is not exclusive: any MCP server in the same category works.